Some questions to an aquarium-care assistant are trivial ("what temperature for guppies?") and some are hard ("why do my corals keep bleaching?"). The `usage` logs and the code show that most of what Claude generates, on both kinds, is thinking.

Effort is the Claude API lever when thinking makes up most of the output. It can be lowered, and where turns differ it can be set per message: lower for the guppy question, unchanged for the coral diagnosis. If the app splits independent research among subagents running side by side, each subagent can have its own model and effort, though each reads its own context, so cost can rise.

Lower effort trades capability directly for time. The developer checks quality on the eval and looks at two timings, the typical wait and the slow tail (the slowest tasks), because they respond to different levers.